`<compression-rules>` is the block of the Claude Cookbook's session memory prompt (Python recipe "Session memory compaction") that tells Claude how to shrink a conversation into a summary. It gives recent messages more weight, since the end of the transcript is the active context. It also drops pleasantries, acknowledgments and filler, along with system context that will be re-injected separately. Two of its lines:

```text
- Omit pleasantries, acknowledgments, and filler ("Sure!", "Great question")
- Omit system context that will be re-injected separately
```